**Q: As I remember it, Claude Desktop 3P asks before Claude touches any site in the built-in browser, even in Auto mode. Still right?**

Only before version 19.28495.1. From Claude Desktop on third-party (3P) 19.28495.1 onward, in Auto mode or bypass permissions mode, in a task or a Code session on the device, Claude opens, reads, and acts on sites without a question. That includes pages behind the user's sign-in.

In those two modes, the app still asks about three kinds of site:

* Sites on Anthropic's list of financial sites
* Sites on your private network, with some exceptions
* Sites that the site safety check flags for confirmation, unless you list the site in `builtinBrowserAllowedDomains` under the `block` policy